**My Managed Agents session is parked on a custom tool call. I unblock it with `user.tool_confirmation`, same as approving bash, correct?**

That request will fail. In Claude Managed Agents, a custom tool takes a result, never a confirmation, and sending `user.tool_confirmation` for one returns a 400 error. The event to send is `user.custom_tool_result`.

The assistant-ui quickstart in anthropics/claude-quickstarts shows both cases. Its `bash` tool is set to `always_ask`, so the session waits for an Allow or Deny click, which is sent as `user.tool_confirmation`. Its custom `show_chart` tool is not run by Managed Agents at all. The app draws the chart itself and reports back with a `user.custom_tool_result` reading "Rendered to the user in the chat.", which lets the agent continue.